A news aggregator tags every article by requiring the model to call some tool on each request. After the model ID changes from Claude Sonnet 5 to Claude Opus 5.6, even the step that estimates request size fails:

```text
tool_choice: type "tool" and "any" are not supported for this model.
```

Claude Opus 5.6 doesn't support forced tool use. The `tool_choice` types `any` and `tool` return a 400 error, and the token counting endpoint rejects them too, which explains the failed estimate. This is a breaking change for code coming from Claude Opus 5, 4.8, 4.7, 4.6, 4.5, 4.1, or Claude Sonnet 5.

The developer should search for `tool_choice` (`toolChoice` in Java and PHP, `ToolChoice` in C# and Go) and switch to `auto` with strict tool use or structured outputs. The prompt should state when the tool applies, and the code must cope with responses lacking a `tool_use` block.